A backend engineer needs each picture of a fund's trading notice to become one record holding the fund's name and a list of individual trades. Her current approach pulls values out of free text with regular expressions.

LlamaIndex's `MultiModalLLMCompletionProgram`, used with Claude in the Claude Cookbook's Python multi-modal notebook from March 8, 2024, lets her declare that shape as a Pydantic class. The `output_cls` argument of `from_defaults` names the class the answer is parsed into. The notebook passes `TickerList`, which has a `fund` string and a nested list of `TickerInfo` objects:

```python
from pydantic import BaseModel

class TickerInfo(BaseModel):
    """List of ticker info."""
    direction: str
    ticker: str
    company: str
    shares_traded: int
    percent_of_total_etf: float

class TickerList(BaseModel):
    """List of stock tickers."""
    fund: str
    tickers: list[TickerInfo]

llm_program = MultiModalLLMCompletionProgram.from_defaults(
    output_cls=TickerList,
    image_documents=image_documents,
    prompt_template_str=prompt_template_str,
    multi_modal_llm=anthropic_mm_llm,
    verbose=True,
)
```

The other arguments carry the loaded images, the prompt text and an `AnthropicMultiModal` instance, LlamaIndex's Anthropic class for working with images.